After a trade show, a marketing coordinator has 150 new prospects to load into Salesforce, and one request per person seems wasteful. Salesforce's collections endpoints handle up to 200 records in one call, as the salesforce-api skill in Anthropic's claude-tag-plugins repository documents:

```
POST / PATCH / DELETE /composite/sobjects
```

The records can share one `attributes.type` or mix several. `POST` creates them, and `PATCH` updates them, in which case each record needs its `Id`. The placement of `allOrNone` differs by method: it is a query parameter for `DELETE` and a body field for `POST` and `PATCH`.

If some prospects may already exist and carry an external ID, `PATCH /composite/sobjects/{type}/{extField}` upserts (creates or updates) up to 200 records by that field. To check the outcome, `GET /composite/sobjects/{type}` reads a batch by ID, with comma-separated `ids` and `fields`.